**Connection Info in the MCP Inspector**

Connection Info is an MCP Inspector view that reports the result of authorization against an MCP server. After an OAuth flow has completed, it shows three things: the authorization status, the dynamically registered client (the client created through dynamic client registration), and the scopes that were granted.